**How to send a parameter that the Go types don't include**

The Anthropic Go SDK is typed around the documented Claude API, but you can still send a parameter that its structs lack. Start by deciding where the value travels.

1. If it belongs in the URL's query string, pass the request option `option.WithQuery()`. A request option is a value from the `option` package that you supply to the client or to a single call.
2. If it belongs in the JSON body, pass `option.WithJSONSet()`.
3. As an alternative for the body, call `SetExtraFields` on the params struct itself.

The first argument of `option.WithJSONSet()` is a path written in sjson syntax (github.com/tidwall/sjson), which lets you reach inside nested objects. The `Foo` types below are made up for illustration and are not part of the SDK:

```go
params := FooNewParams{
	ID: "id_xxxx",
	Data: FooNewParamsData{
		FirstName: anthropic.String("John"),
	},
}
client.Foo.New(context.Background(), params, option.WithJSONSet("data.last_name", "Doe"))
```

Here the typed struct supplies the ID and the first name, and the path `data.last_name` places a `last_name` field with the value `"Doe"` inside the `data` object.

To inspect what came back from a real call, work from the response struct. When `message` is the result of `client.Messages.New()`, the call `message.RawJSON()` returns the complete response as a string of raw JSON.